Effective Delegation, in Claude Academy's AI Fluency Framework Foundations course, has two requirements. One is domain expertise, meaning expertise in your own field. The other is an understanding of AI capabilities. Delegation is the competency of deciding what work to do yourself, what to do with AI, and what to leave to AI, and the course describes it as essential for working effectively and efficiently with AI systems.